**One helper function for all three key providers**

A single Python helper can add a customer-managed encryption key (CMEK) to Claude Platform from AWS, Google Cloud, or Azure, because the documented Admin API calls for the three clouds share their shape. Each passes a friendly name and the same geo value, `"us"`, and only the provider details vary. The shared arguments of `client.organization.external_keys.create()` are `display_name` and `geo`, and the varying one is `provider_config`.

```python
def add_external_key(client, name, provider_config):
    return client.organization.external_keys.create(
        display_name=name,
        geo="us",
        provider_config=provider_config,
    )
```